**Briefing: the paid-in-the-last-14-days check**

*What it is.* The invoice-chase skill in Anthropic's Small Business plugin drafts reminders for overdue invoices. Before drafting anything, it tells Claude to check settlements in PayPal, Stripe, Square and Shopify, across every connected processor and not only PayPal. If any of them shows a recent payment, the invoice is flagged "possibly paid — verify" and no reminder is drafted.

*Why it exists.* The skill gives the case of a customer who paid through Stripe on Friday and receives a QuickBooks-driven reminder on Monday. It calls this its single most damaging failure: it is embarrassing, it looks careless, and it lands on the customers who pay reliably.

*How far back it looks.* The window is 14 days for every source except PayPal. PayPal is queried over 7 days, or 3 days on a rate-limit retry, because wider windows trigger its 429 errors. When PayPal ran on the short window, Claude is to say so in the summary.

*How customers are matched.* Email is the key wherever both the ledger and the processor or storefront expose one. Failing that, the match is by name, and the table marks it "name match only — verify". The reason is that a processor's record and a ledger's record for the same person routinely differ in name form, while the email stays stable.

*The Airwallex exception.* Airwallex needs one list call and no date window. Its check is the invoice's own `payment_status`: an invoice that reads `PAID` while the ledger still carries the balance is treated as possibly paid and flagged for verification.